L'Oréal's Claude-based conversational analytics lets employees query data directly. An employee with an ad-hoc question can ask it in natural language instead of building a custom dashboard to answer it. The Claude case study on L'Oréal calls this a fundamental change in how the company's workforce can access and analyze information.